Capacity planning beyond the endpoint numbers

Ahead of a holiday sale, a developer at a furniture retailer fills in a capacity sheet for the shop's order-support agent. He expects 120 new sessions and 500 status lookups per minute at peak, sees that both numbers are under the endpoint limits, and marks the launch as safe.

The sheet is incomplete. Claude Managed Agents (beta, header `managed-agents-2026-04-01`) does limit each organization to 300 requests per minute on create endpoints and 1,200 requests per minute on read endpoints, and his estimates fit. Those are not the only constraints, though. Organization-level spend limits and usage-tier rate limits also apply on top of the endpoint limits.

He should add two more rows to the sheet, one for the organization's spend limit and one for the rate limits of its usage tier, and compare the expected peak load with each.